**Q: Environment CRUD on Claude Platform on AWS: is there one IAM permission for it, or several?**

Several. Access is controlled through AWS IAM, where every API route maps to an action carrying the `aws-external-anthropic` prefix. The environment lifecycle is split this way:

| Route | IAM action |
| --- | --- |
| `POST /v1/environments` | `CreateEnvironment` |
| `GET /v1/environments` | `ListEnvironments` |
| `POST /v1/environments/{id}` | `UpdateEnvironment` |
| `POST /v1/environments/{id}/archive` | `ArchiveEnvironment` |
| `DELETE /v1/environments/{id}` | `DeleteEnvironment` |

In a policy, each name takes the prefix, as in `aws-external-anthropic:ArchiveEnvironment`. Archiving and deleting are distinct permissions, so a role can hold one without the other. Fetching a single environment by ID falls under `GetEnvironment`, which is separate from `ListEnvironments`.